# Worked example: a research subagent in Claude Code

A developer on macOS wants a Claude Code subagent that searches a repository and reports a summary. The YAML frontmatter of the definition reads:

```yaml
---
name: safe-researcher
description: Research agent with restricted capabilities
tools: Read, Grep, Glob, Bash
---
```

Two fields restrict a subagent's tools. `tools` names what the subagent may use, and `disallowedTools` names what to remove. If one tool appears in both fields, the subagent loses it.

This list omits Edit and Write, but the subagent is not read-only, since Bash can still change files. The other approach, `disallowedTools: Write, Edit`, takes away those two tools and leaves Bash, MCP tools and the rest of the available tools in place.

The developer's main conversation has no Glob or Grep tool. On macOS, Linux and WSL, a subagent can receive Glob and Grep even when the main conversation lacks them.

Next the developer looks for a way to configure extended thinking for this subagent alone. There is none, because subagents take their extended thinking configuration from the main conversation.

Effort level is adjustable. For one hard investigation, the developer asks Claude to run `safe-researcher` at a specific effort level. On Claude Code v2.1.292 or later, Claude can pass an `effort` parameter for that invocation, as it can for any non-fork subagent. That parameter would override an `effort` field in the definition, and it still holds if the subagent is resumed. If `CLAUDE_CODE_EFFORT_LEVEL` is set in the environment, it takes precedence over the parameter and the field alike.